A food-truck marketplace forwards its menu agent's model traffic through an in-house gateway, named in `ANTHROPIC_BASE_URL`. The developer wants the gateway's log to show which agent run made each call, and is about to invent a tagging scheme.

Self-hosted Claude Managed Agents already supplies tags when the inference provider, the service answering model calls, is the Claude API. Each model call carries up to three headers with IDs that the server generated:

- `anthropic-managed-agents-session-id`: the session that the call serves
- `anthropic-managed-agents-agent-id`: that session's agent
- `anthropic-managed-agents-environment-id`: that session's environment

When `ANTHROPIC_BASE_URL` names a proxy or gateway, the headers go there, so the gateway can record them. No setting turns them off. Under any other inference provider, the server never sends them, so logging built on these headers would lose them after a provider change.